A team that has decided to automate support chat with a language model still has to pick one. It can ask whether natural, context-aware conversation is a priority, whether customers often raise complex, open-ended queries that should not get scripted replies or need each phrasing programmed, and whether it must support many languages. On that last point, Claude covers over 200 languages with no per-language chatbot or extensive translation process. These are the points Anthropic raises for choosing Claude over other LLMs.